**Questions about what the clinical-trial-protocol skill displays**

The clinical-trial-protocol skill in Anthropic's anthropics/healthcare GitHub repository guides Claude through six steps (0 to 5) to draft a trial protocol for a device or drug. These answers cover the messages of its full workflow.

*How is progress reported?*
The skill tells Claude to show "Progress: [X/6] steps complete" and an estimated remaining time. Steps already marked complete in the metadata are skipped with "✓ Step [X] already complete".

*What happens when a step fails?*
Claude is to ask the user to retry or exit, and to save the current state so the workflow can resume.

*What if the research server is missing?*
Protocol research requires an MCP (Model Context Protocol) server, and no fallback is available. Step 1 detects the problem, and the skill displays an error with installation instructions. The user can retry after installing the server.

*Which details appear after Step 4?*
The Protocol Completion Menu opens with these lines, with the protocol details filled in from metadata:

```
Protocol Details:
  • Study Design: [Design from metadata]
  • Sample Size: [N subjects from metadata]
  • Primary Endpoint: [Endpoint from metadata]
  • Study Duration: [Duration from metadata]

Protocol file: waypoints/02_protocol_draft.md
File size: [Size in KB]
```

*What does the final summary contain?*
It gives the intervention name, type and indication, the protocol details, the list of completed steps, the location of the final file (`waypoints/protocol_complete.md`) and a list of the waypoint files, which are the saved files in `waypoints/`. Disclaimers state that an FDA Pre-Submission, biostatistician review and IRB (institutional review board) approval are required.